An engineering lead at an insurance software company is scoping a feature that shortens long contracts. His list of worries has several items: what to ask the model, how to pull out specific details, what to do with very long files, and how to tell whether the output is any good.

"Summarization with Claude", a Claude Cookbook guide in Python published on August 7, 2024, addresses each item. It covers crafting effective summarization prompts and extracting specific metadata from documents. It deals with documents longer than typical token limits. It shows how to evaluate summary quality with automated methods such as ROUGE scores, a traditional empirical method, and Promptfoo custom methods. It also covers improving summarization performance iteratively, and it closes with general tips on optimizing summarization workflows. His team can use those topics as the outline of the project.